When Claude refuses a connector's upload request, or a file goes missing from a download result, the address or headers supplied by the MCP server may be too large. A signed storage URL longer than 8,192 bytes has that effect. So does a 17th header, a header name over 128 bytes, or a header value over 4,096 bytes. These are Claude's limits on the target URL and target headers in file transfers, which use the experimental `io.modelcontextprotocol/files` MCP extension.